# Decision guide: approvals from `PreToolUse` hooks in the Claude Agent SDK

A `PreToolUse` hook is a callback that the Claude Agent SDK (Python or TypeScript) runs before a tool call. It can return a `permissionDecision`, and it can change the tool's arguments by returning `updatedInput`. The right combination depends on who should approve the call.

| Goal | `permissionDecision` alongside `updatedInput` |
|---|---|
| Change the input and let the normal permission evaluation decide | Omit it; the modified input still applies |
| Change the input and approve it automatically | `'allow'` |
| Change the input and have the user approve the result | `'ask'` |
| Any goal that needs the change to apply | Not `'defer'`, which drops the modified input |

**If the application spawns several subagents,** expect that each may request permissions separately for its own tool calls, so prompts can multiply. Two remedies are available. A `PreToolUse` hook can auto-approve specific tools, or you can configure permission rules, which subagents inherit from the parent conversation.

**If calls are refused that should have passed,** look at the hooks before changing the design. Log the permission decision and reason returned by each `PreToolUse` hook and see which one answered `'deny'`. Then review the matchers, the patterns tested against the tool name. A pattern may cover more tools than intended, and an empty one covers every tool. For example, a callback written to deny certain file edits belongs behind a matcher such as `"Write|Edit"`; registered with an empty matcher, it runs for all tool calls.